**Using Private Service Connect between a gateway and Google Cloud's Agent Platform**

When a Claude apps gateway should reach Google Cloud's Agent Platform over Private Service Connect, its aiplatform endpoint has to be replaced with an address such as `https://us-east5-aiplatform-<endpoint-name>.p.googleapis.com/v1`. The override belongs on the `vertex` entry under `upstreams` in `gateway.yaml`, beside `region`, `project_id` and `auth`. The field that carries it is `base_url`:

```yaml
    base_url: https://us-east5-aiplatform-<endpoint-name>.p.googleapis.com/v1
```